**Claude Code handed control back to me in the middle of a `/goal`, but the goal still shows as set and I saw no error. Why did it stop?**

One cause is a run of turns with no tool use. A goal normally loops: the evaluator model checks your completion condition after each turn, and Claude continues if it isn't met. If Claude replies to the evaluator several turns in a row without using a tool, Claude Code halts that loop and returns control to you.

The goal is not cleared in this situation, so there is nothing to set again. Send your next prompt and evaluation resumes after it. Running `/goal` with no arguments shows the condition and the evaluator's most recent reason.